**Worked example: adding a connector from Claude Code on a Team plan**

Priya is a member of a Team organization and wants a remote MCP (Model Context Protocol) server as a claude.ai connector. On Team and Enterprise plans, an Owner can add connectors for the organization and members connect them. She is logged in to claude.ai and runs:

```bash
claude mcp add --web tracker https://tracker.example.com/mcp
```

Her first try prints `--web isn't available yet`. Team and Enterprise plans need Claude Code v2.1.332 or later, which she has, so she retries in case the plan check hadn't finished. Had the message stayed, she could have added the server to her Claude Code configuration with `--transport http`, or taken the Owner route described next.

The second try stops at `Claude Code didn't find that address`. (`Claude Code couldn't check this address` is handled identically.) She looks at claude.ai/customize/connectors, where she would connect the connector if it were present. It isn't, so she asks an Owner to add it in **Organization settings > Connectors** and runs the command again afterward. The message `claude.ai doesn't list` likewise means rerunning once the organization has added the connector.

Her next try prints `A connector at that address is on your claude.ai account, but Claude Code can't use it`. She runs `/mcp` in the same project and turns the connector on. If MCP settings or organization policy had blocked it, she would check `deniedMcpServers` and `allowedMcpServers` or ask her administrator.

Colleagues may meet other policy stops. `turned off by your organization's connector settings` calls for asking an Owner for access. `Your organization manages this computer's MCP servers` calls for asking the administrator to add the server to the managed configuration. `Your MCP settings or your organization's policy don't allow` leads to those same two settings or the administrator.